`/tracking-audit` is a command of Adspirer Marketing Analytics, the Claude marketplace plugin made by Adspirer. It runs a read-only audit that grades conversion tracking across the user's ad platforms, GA4 (Google Analytics 4), Tag Manager and the Meta Pixel. The audit also lists the gaps to fix.

```
/tracking-audit
```